`skills.create` is narrower than its name suggests on Claude Models on Google Cloud (Anthropic managed): this IAM permission authorizes `POST /v1/skills` and nothing else. Likewise, `skills.delete` authorizes only `DELETE /v1/skills/{skill_id}`. Neither reaches skill versions. For `POST /v1/skills/{skill_id}/versions`, which adds a version, and `DELETE /v1/skills/{skill_id}/versions/{version}`, which removes one, the required permission is `skills.update`.